An MBA student has a spreadsheet full of figures on rival airlines and cannot tell which ones should carry over into his cash flow valuation. The DCF command in the financial-analysis plugin of Anthropic's anthropics/financial-services repository names four key outputs for Claude to capture from comps, the analysis of comparable public companies, and gives each a purpose in the discounted cash flow (DCF) model.

The median EV/EBITDA multiple (enterprise value over earnings before interest, taxes, depreciation and amortization) informs the terminal value exit multiple, which prices the business at the end of the forecast. The median EV/Revenue multiple is a sanity check on the DCF output. Peer growth rates are the benchmark for revenue projections, and peer margins are the benchmark for margin assumptions. For the student, that means four items from the airline sheet, each tied to a specific part of the model.